# Lookup guide: from error string to type in the Claude Messages API

Error strings in the Claude Messages API belong to different types. This guide starts from the string and leads to the type that defines it, for Threads and for tools.

**Strings that begin with `thread_`.** These are `error_code` values of error-detail objects.

| `error_code` | Object | Other fields |
|---|---|---|
| `"thread_not_found"` | `ThreadNotFoundErrorDetails` | none |
| `"thread_fingerprint_mismatch"` | `ThreadFingerprintMismatchErrorDetails` | none |
| `"thread_continue_in_flight"` | `ThreadContinueInFlightErrorDetails` | none |
| `"thread_already_continued"` | `ThreadAlreadyContinuedErrorDetails` | none |
| `"thread_unsupported_request"` | `ThreadUnsupportedRequestErrorDetails` | `unsupported` |

Only the last row offers more to read. Its `unsupported` array, which may be omitted or null, lists request fields or organization settings that Threads do not support. Should an entry be a value that your client does not recognize, the Messages API reference says to send the full conversation without `thread`.

**Strings that begin with `tool_`.** Two error-detail objects fit here. `"tool_name_conflict"` is the `error_code` of `ToolNameConflictErrorDetails`, and `"tool_reference_unresolved"` is the `error_code` of `ToolReferenceUnresolvedErrorDetails`.

**Tool search result codes.** `ToolSearchToolResultErrorCode` is an enumeration of strings rather than an object. Its four members are `"execution_time_exceeded"`, `"too_many_requests"`, `"unavailable"` and `"invalid_tool_input"`, and none of them carries a `thread_` or `tool_` prefix.